# Worked example: moving a classifier from Claude Haiku 4.5 to Claude Haiku 5.5

A ticket classifier built for Claude Haiku 4.5 on the Claude API relied on three techniques. It capped thinking with `budget_tokens`, set a non-default `temperature`, and used assistant prefill, meaning that `messages` ended with a partial `assistant` turn for the model to continue:

```json
"messages": [
  {"role": "user", "content": "Classify: my invoice is wrong."},
  {"role": "assistant", "content": "{"}
]
```

After the switch to Claude Haiku 5.5, each of the three causes a 400.

**Step 1: thinking.** On older models that take `budget_tokens`, the rule is that the value stays below `max_tokens`, and an equal or larger value gives a 400. Adjusting the numbers does not help on Claude Haiku 5.5, which rejects the field. The request uses adaptive thinking together with an effort level:

```json
"thinking": {"type": "adaptive"},
"output_config": {"effort": "medium"}
```

**Step 2: sampling.** The sampling parameters come out of the request.

**Step 3: output format.** The prefilled turn is deleted so that `messages` ends with a user turn, and structured outputs take over the job of shaping the reply.

```json
"messages": [
  {"role": "user", "content": "Classify: my invoice is wrong."}
]
```

**Step 4: two checks before deploying.** The first entry in `messages` must also have the role `user`, since a leading `assistant` message returns a 400. And if the response turns out to be a 404, the model ID deserves a look, because a typo there produces that status.